To get a chance to approve or refuse each browser action before it happens, an agent built on the beta browser toolset in the Claude Python or TypeScript SDK needs one hook that sees all calls about to execute, whichever member (toolset action) Claude chose. That hook is the `confirm` callable. Because clicks and typing reach it just as `javascript_exec` and `file_upload` do, the callable itself decides which calls deserve a question. Leave it out and no approval is ever requested.